**The `next_page` cursor in Get Project Usage**

`next_page` is a top-level field in responses from the Claude API's beta Get Project Usage endpoint (`GET /v1/organizations/analytics/projects`), next to the `data` array. It holds an opaque cursor for the following page, or null when no more results exist. The caller returns the cursor in the `page` query parameter. Here `NEXT_PAGE` holds the earlier response's value:

```bash
curl -G https://api.anthropic.com/v1/organizations/analytics/projects \
    --data-urlencode "page=$NEXT_PAGE" \
    -H 'anthropic-version: 2026-10-21' \
    -H "Authorization: Bearer $ANTHROPIC_API_KEY"
```

A Claude Enterprise plan and the `read:analytics` scope are required.